**Where an MCP client puts its credential**

An MCP client that talks to a protected Model Context Protocol server over HTTP keeps its credential out of the URL. Each HTTP request carries it in a header instead:

```http
POST /mcp HTTP/1.1
Host: your-server.com
Authorization: Bearer eyJhbGciOiJSUzI1NiIs...
```

That credential is the OAuth access token. The client received it from the authorization server's token endpoint, in a JSON response such as `{"access_token": "eyJhbGciOiJSUzI1NiIs...", "token_type": "Bearer", "expires_in": 3600, "scope": "mcp:tools"}`. Sending the header once is not enough, because it belongs on every request to the MCP server.